`claude-opus-5-6` is the recommended default model for a Claude Managed Agents agent config, the reusable, versioned definition that holds the tools, skills, model and system prompt. The other suggested choice is `claude-fable-5-2`, the identifier for Claude Fable 5.2, which is intended for the hardest long-horizon work. Jobs outside that category start from `claude-opus-5-6`.